Sports match recaps appear bit by bit on a local news site's editing screen, and its C# developer has just switched the call to a form that reveals HTTP headers. Now the question is how to loop over the incoming pieces again. In the Anthropic C# SDK, the `WithRawResponse` prefix gives access to headers, status code and raw body. When the call is `CreateStreaming`, the raw response offers `Enumerate()`, which deserializes it to an `IAsyncEnumerable`. An `await foreach` loop then reads each item. For a non-streaming raw response, the counterpart is `Deserialize()`.

```csharp
using System;
using Anthropic;
using Anthropic.Models.Messages;

AnthropicClient client = new();

MessageCreateParams parameters = new()
{
    MaxTokens = 1024,
    Messages = [new UserMessageParam { Content = "Recap a 2-1 home win" }],
    Model = Model.ClaudeOpus5_6,
};

var response = await client.WithRawResponse.Messages.CreateStreaming(parameters);
await foreach (var item in response.Enumerate())
{
    Console.WriteLine(item);
}
```